# Questions and answers: sharing images with Claude

**Which image formats does Claude accept?**
There are four: PNG, JPEG, WebP and GIF.

**How large can an image be?**
In a chat, an image can measure up to 8000x8000 pixels. The general chat limits also apply: no file may exceed 500MB, and one chat holds up to 20 files. For documents, a chat accepts PDFs of up to 1000 pages, and additional token limits may apply based on the length of extracted content.

**Is there a recommended minimum?**
For best results, use images of 1000x1000 pixels or larger, and avoid small or low-resolution ones where possible. Given a 300x300 thumbnail and the 2000x2000 original, upload the original.

**Do I have to use the file picker?**
No. Copy the image and paste it into Claude from the clipboard. Dragging a file and dropping it directly into the chat window works as well, for images and for other supported files.

**How do I send a picture from my phone?**
Tap "+" in Claude for iOS or Claude for Android. The choices are "Camera," "Photos" and "Files." On iOS, the last one reads "Add files" in some versions of the app.

**Can I attach 25 screenshots to one chat?**
That is five more than the 20-file maximum for a chat, so choose the 20 that matter most or use a second chat for the rest.